**Get RBAC Role: values in the example response**

Get RBAC Role, the Claude API endpoint that retrieves a role-based access control (RBAC) Role for Claude Enterprise organizations only, has an example response describing a role named "Project Editor". Its `type` is `rbac_role`, its `id` starts with the prefix `rbac_role_`, and its `source` is an object whose own `type` is `built_in`. The relevant fields are:

```json
{
  "id": "rbac_role_016J8xVtKpDq3Wy9ZmN2hR4s",
  "display_name": "Project Editor",
  "source": {
    "type": "built_in"
  },
  "type": "rbac_role"
}
```